**Annotated request: one fast mode call in the Python SDK**

This Messages API call on the Claude API asks Claude Opus 5.5 to run in fast mode, the faster inference configuration that raises output tokens per second by up to 2.5x at premium pricing.

```python
client = anthropic.Anthropic()

response = client.messages.create(
    model="claude-opus-5-5",
    max_tokens=1024,
    speed="fast",
    messages=[{"role": "user", "content": "Explain what a hash table is"}],
)

print(response.usage.speed)  # "fast" or "standard"
```

**`speed="fast"`.** This argument is the opt-in for the Messages API. Microsoft Foundry is the exception: there the request omits `speed` and goes to a deployment of the fast mode model.

**`model="claude-opus-5-5"`.** The model determines whether a beta header is required. On Claude Platform, a beta header gives a request access to experimental features and new model capabilities before they become part of the standard API, and the one for fast mode is `fast-mode-2026-02-01`. It is required for Messages API requests to Claude Opus 5. No required header is listed for Claude Opus 5.5, which is why this call has none, nor for Claude Fable 5.2, Claude Mythos 5.2 or Claude Opus 5.6. Fast mode in Managed Agents has no required header listed either. Changing the model in this call to `claude-opus-5` would make the header necessary, along with research preview access from an account manager.

**`client.messages.create`.** Fast mode uses the same Messages API endpoint, `/v1/messages`, as standard speed. Zero data retention (ZDR) applies regardless of the speed setting, so adding or removing `speed="fast"` does not alter it. Fast mode is ZDR eligible, with restrictions that apply to Covered Models.

**`response.usage.speed`.** This field reports the speed at which the request ran.